A language-tutoring company is importing its whole session history into a data warehouse, and the column for "which rule decided this call" comes out empty on many rows. The developer suspects a broken export.

Gaps are expected in Claude Managed Agents (beta, header `managed-agents-2026-04-01`). The `evaluation` object, which names the permission policy behind a tool call's outcome, is absent in two cases. First, when the agent names a tool that isn't enabled in the session, the server denies the call without evaluating any policy, leaving `evaluated_permission: "deny"` alone. Second, events recorded before `evaluation` was introduced omit it. Read those as `always_allow` when `evaluated_permission` is `"allow"` and as `always_ask` when it is `"ask"`. This Python function fills the column from an event's JSON:

```python
def policy_for(event):
    if "evaluation" in event:
        return event["evaluation"]["type"]
    older = {"allow": "always_allow", "ask": "always_ask"}
    return older.get(event.get("evaluated_permission"))
```